Older events pass, newer ones all fail, and the verifier exits with status `1`: this pattern can mean that your Access Transparency transparency log (beta) now writes a leaf format the installed release cannot rebuild. Lacking the format's optional fields does not spare an event from failing. Anthropic's verifier handles `0x01` in all releases, but `0x02` needs `v0.2.0` or newer. The command that reveals which release you have is:

```bash
axt-verify version
```